Delegation infrastructure is what admins build during the technical setup of an enterprise Claude Cowork deployment. It has three parts. Identity controls gate who can delegate work to Claude. Connectors give Claude the tools to do that work. Observability lets admins see what is happening. Completing the technical setup steps deploys Claude Cowork to the organization.